# Design note: three problems, three builds in AI Fluency for Scientists (beta)

Learners in Claude Academy's AI Fluency for Scientists (beta) course build a workspace, an agent and a benchmark. Each one answers a limitation that the course identifies.

**Problem 1: generic answers.** The course observes that AIs tend to respond generically when they lack context about your work. It teaches what an AI needs to know to be helpful and how to keep that context in place from one session to the next.
*Build:* a workspace in which Claude already knows your research, so you no longer explain it. The target is an AI that knows your research, your methods and your goals.

**Problem 2: chat needs you present.** In a chat you steer every step, which means the time savings stop when you leave. The alternative is agentic work, where you pass along a complete workflow and learn whether you can rely on the outcome.
*Build:* an agent that looks for new papers in your field and sends you a report each week.

**Problem 3: public scores don't describe your work.** New models arrive often, and their published scores reveal little about how they handle your tasks. The course replaces them with a measurement you can repeat, and asks you to decide ahead of time what you will do when a model improves.
*Build:* a benchmark of five tasks. With it, you can tell within minutes of trying a new model whether it is better at the work you care about.